Temper is the verified, policy-driven runtime environment in which Datadog's agents can build their own tools. The need for it emerged from Helix, Datadog's Kafka-comparable streaming service. Sesh Nalla, VP of engineering at Datadog, said that with Helix the bottleneck moved again: agents could build large parts of the system, but humans still had to coordinate to ship the work to production through tools and mechanisms built for humans.